**Q: Our `main` (default) and `release` branches both have classic protection rules. Does Code Review consider both protected?**

Only `main`. When Claude Code's Code Review decides which copy of `REVIEW.md`, its review instruction file, to read, it counts protection differently by branch:

* **Default branch**: a classic branch protection rule or a ruleset counts.
* **Any other branch**: only a ruleset counts.

Since no ruleset protects `release`, a pull request targeting it gets the `REVIEW.md` copy from your protected `main`. To have reviews read the copy on `release`, protect it with a ruleset that turns on **Restrict updates**, or **Require a pull request before merging** with at least one required approval. On a non-default branch, the pull request rule also needs approvals dismissed on a new push or approval of the last push required.